**Why a parent organization's key shows no copied activities**

Someone querying the Claude Compliance API activity feed with a parent organization's key will never see the per-organization copies of activities that apply to several organizations, such as some sign-outs or some changes to the parent's security settings. Narrowing the request to particular organizations through the `organization_ids[]` filter still yields no copies. Retrieving a given organization's copies takes a key restricted to that one organization, used on `GET /v1/compliance/activities`.